One customer of a family-history research tool has kept the same conversation open since Monday, tracing parish records. On Wednesday the developer upgrades the agent so that it can search many archives in a background batch. New customers can use the ability, but this customer's conversation behaves as before.

This is expected in Claude Managed Agents (beta). Updating an agent from the `coordinator` type to `multiagent_20261001` does not change sessions that already exist. The new `multiagent` block applies to sessions created after the update.

Monday's session therefore still cannot start workflow runs, the background programs that coordinate many agents, and it still cannot define its own subagents. To give the customer the new behavior, the application creates a new session with the updated agent and describes the research in a `user.message`. Sending the update again would not alter the old session. The newer type is not offered on Amazon Bedrock.